Zero of 280 attempts on physics problems, 13 of 1,479 on Humanity's Last Exam and 5 of 300 on the DRACO research benchmark: that is how often a Claude Opus 5.5 lead agent on the Claude API started a helper in Anthropic's runs without the elapsed-time sentence and clock. A tool let it start as many same-model helpers as it wanted. Because it seldom did, figures reported for the team configuration largely describe one lead agent operating with the team's own instructions and tools.